Building model selection for an editor plug-in, Sofia receives a list of suggested model names from a server along with scores for cost, speed and capability. Her draft sorts the names alphabetically and lets the scores decide.

The Model Context Protocol (MCP) sets a different order for a client that acts on `ModelPreferences` during a `sampling/createMessage` request. When `hints` contains several entries, the client MUST evaluate them in order, so that the first match is taken. The client SHOULD rank hints above the numeric fields `costPriority`, `speedPriority` and `intelligencePriority`, but it MAY still use those numbers to select among ambiguous matches. Sofia should drop the sort, walk the list as sent, and consult the scores when a hint fits more than one model.

The preferences as a whole remain advisory. `ModelPreferences` is deprecated as of protocol version 2026-07-28 (SEP-2577) and remains for at least twelve months.